**Q: We don't have Clio or a shared drive hooked up, so I figure the legal-clinic plugin is useless to us. True?**

Not true. Anthropic's `legal-clinic` plugin for law school clinics (repository anthropics/claude-for-legal) can work with the Clio case management system and with document storage in Google Drive, SharePoint or Box, but its `cold-start-interview` skill says you don't need all of these. The core features work with local file access alone: intake, draft, client letter, research-start, deadlines, semester handoff and supervisor review. Where a feature lacks the connector it would use, the skill says it falls back to a manual alternative instead of failing silently. Without Box, for example, you paste documents rather than pulling them in.